Who notices a Safety Case, and who answers it, when a platform company's customer keeps Enterprise Frontier Safeguards data in their own bucket? On Claude Platform, both jobs fall to the customer. Anthropic won't notify them, and the company has no way to reply in their place. To find out about a case, the customer configures alerts for new files. To reply, they provide a response file, placing it in their own folders if the bucket is on Google Cloud Storage.